When some people or services must not reach certain resources on Claude Models on Google Cloud (Anthropic managed), workspaces alone aren't enough, since they don't limit who can read, use, or manage what they hold. Move those resources into a Google Cloud project of their own. Expect to go through the account setup again for that project from step 2 (enabling the services) onward, because an Anthropic organization belongs to a single project.